# Questions and answers: links and leftover directories in the Claude Code plugin cache

Claude Code keeps marketplace plugin files in `cache/` under the plugins root, which is `~/.claude/plugins` by default.

**Why does a cache entry contain links?**
The plugin may be a `command`-source plugin in link mode. For such a plugin, Claude Code loads the directory that the command printed in place, and it reaches that directory through links in the cache entry.

**Can a plugin author symlink a component to files elsewhere on disk?**
No. Claude Code rejects a component path that resolves outside the plugin root, and that includes a symlink leading outside the plugin. Links between plugins within one marketplace are the exception. A path that points outside as written, such as `../shared-utils`, is rejected too.

**Does loading in place relax that rule?**
It applies equally to in-place plugins and cached copies, and to paths declared in `plugin.json` or in a marketplace entry.

**What happens after a rejection?**
A `path escapes plugin directory` error appears. The plugin still loads, minus the rejected component.

**What is the `.orphaned_at` file?**
It is a marker that Claude Code writes into the previous version directory when you update or uninstall a plugin. Once the marker is at least 14 days old, a background cleanup removes the directory.

**Why is an old version still there after 14 days?**
There are two known reasons. The cleanup skips a version that it sees a session on the same machine still using. It also runs only while `installed_plugins.json`, the record of installs, lists at least one. After you uninstall your last plugin, orphaned directories remain until you install another.